**Q: Can I model the plugin marketplace fields in Claude's Plugins API as strict enums and throw on anything unexpected?**

Strict enums are risky for three fields: `default_installation_preference`, `source` and `sync_status`. For each, the Plugins API returns a value it doesn't yet name exactly as stored, so a response from `GET /v1/organizations/plugin_marketplaces` can hold a string outside the named lists.

The named values are:

- `default_installation_preference`: `required`, `auto_install`, `available`, `not_available`
- `source`: `manual`, `github`, `gitlab`, `public_git`, `directory`
- `sync_status`: `success`, `in_progress`, `failed_content`, `failed_transient`, `failed_auth`, `failed_limits`

Parse these as strings or add a fallback case that keeps the raw value. Also allow null for `default_installation_preference` and `sync_status`. The `type` field is different: it is always `plugin_marketplace`.